# Pairing session: why does this helper pop a message?

Two developers are reading Anthropic's Python loop for async tools on the Claude Messages API, where a slow call first gets a running result and later a final one.

```python
last_results: dict[str, ToolResultBlockParam] = {}


def add_results(results: list[ToolResultBlockParam]) -> None:
    if last_results:
        messages.pop()
    for result in results:
        last_results[result["tool_use_id"]] = result
    messages.append({"role": "user", "content": list(last_results.values())})
```

**Ines:** I expected a plain append. What is `messages.pop()` removing?

**Dae-won:** The previous results message, but only while `last_results` has entries. The dict is cleared whenever a non-empty response is stored. Entries mean that no response from Claude has followed those results yet.

**Ines:** Surely a response always follows them.

**Dae-won:** Usually, and then the dict is empty and you get a new `user` message. There are exceptions, though. An empty response is left out of `messages`, and the loop carries on. The loop can also stop before storing anything, either on an error or on a response that stopped early.

**Ines:** So the new results join the old message.

**Dae-won:** Yes. The helper pops it and builds it again from `list(last_results.values())`, which holds the old entries plus the new ones.

**Ines:** Suppose the old message has a running result for `run_tests` and the final summary arrives. Do both appear?

**Dae-won:** Only the summary. The key is `tool_use_id`, so assigning the newer result overwrites the older one for that call. Results of other calls, say a `list_packages` answer in the same message, stay as they were.